Every time an architecture student opens a new chat about her capstone design, she pastes in the same brief, site notes and reading list. After a month she has a dozen scattered conversations on structure, materials and presentation, and she loses track of which ones belong together.

The Projects feature, included in her university-sponsored Claude for Education account, suits this kind of work. Projects let a user create and organize multiple related conversations with shared knowledge bases. A knowledge base here is the body of material that the conversations in a project share. She can create one project for the capstone, make the brief and notes its knowledge base, and keep the related conversations organized there.

Universities may customize certain Claude for Education features or apply specific policies, so her IT department can give the guidelines for her institution.